**Does `page.Items` contain every Claude model?**

*My C# tool prints whatever is in `page.Items` after calling `client.Models.List()`. I've been treating that as the complete list. Could I be missing entries?*

You could. On a list page in the Anthropic C# SDK, such as the `ModelListPage` that the models call resolves to, `Items` holds only one page of results. To walk through all pages, call `Paginate()` on the page and iterate with `await foreach`:

```csharp
using System;
using Anthropic;

AnthropicClient client = new();

var page = await client.Models.List();
await foreach (var m in page.Paginate())
{
    Console.WriteLine(m);
}
```

The first `await` is still required, because `client.Models.List()` returns a `Task<ModelListPage>` and `Paginate()` is called on the page itself. A plain `foreach` over `page.Items` is appropriate only when one page is all you want.